A support engineer, Daniel, wants a dashboard link that opens Claude Code with the request "review open PRs" already typed. His first draft has the sentence pasted straight into the address, spaces included.

In a Claude Code deep link (a `claude-cli://open` URL that launches a terminal session), the prompt travels inside the URL as the `q` parameter, so it must be URL-encoded. Daniel can produce the encoded value by passing his text through the JavaScript function `encodeURIComponent` in a browser console, or by using any URL encoder:

```javascript
encodeURIComponent("review open PRs")
```

The result, `review%20open%20PRs`, goes after `q=`:

```text
claude-cli://open?repo=acme/payments&q=review%20open%20PRs
```

Line breaks in a multi-line prompt are written as `%0A`, and `q` accepts at most 5,000 characters. Claude Code shows the decoded text in the prompt box.